An agent workflow, in Anthropic's article "Common workflow patterns for AI agents—and when to use them", is a structure that establishes the overall flow of a task, defines checkpoints, and sets boundaries for how agents operate at each step, while still allowing dynamic behavior inside those boundaries. A fully autonomous agent, by contrast, decides everything: which tools to use, what order to execute tasks in, and when to stop. Anthropic says workflows don't replace agent autonomy but shape where and how agents apply it.